**Stopping Code Mode code in Claude Code**

*How do I kill a running Code Mode script?*

It depends on what Claude is doing. Code Mode is the experimental feature where Claude writes JavaScript that makes tool calls.

* Claude is responding or waiting on the code: press `Esc`.
* Claude has finished responding and the code is in the background: run `/tasks` in the session, select the running task, and press `x`.

Stopping the code may not end everything it launched. Subagents, shell commands, and MCP calls it started can still be active, so open `/tasks` afterward. Select each leftover and press `x` to stop it.